**We're planning columns for an attestation events table. Which fields come back on an `org_security_control_attestation_updated` entry?**

The Compliance API Activity Feed response has a `data` array, and every element in it is one activity, so one element maps to one row. A Security posture activity of this type looks like this:

```json
{
  "id": "activity_01Hq7ZtYc4Vb2NmKx8RsPd3W",
  "type": "org_security_control_attestation_updated",
  "created_at": "2026-10-20T15:04:00.220114Z",
  "organization_id": "org_01JuY4bkwkH1x4PodBJaWmh2",
  "organization_uuid": "91012d09-e48b-438e-a489-1bebfd8fa6f9",
  "actor": {
    "type": "user_actor",
    "email_address": "priya@example.com",
    "user_id": "user_01WxYzAbCdEfGhJkMnPqRsTu",
    "ip_address": "192.0.2.34",
    "user_agent": "Mozilla/5.0..."
  },
  "control": "directory_sync_enabled",
  "action": "attested",
  "status": "accepted_risk"
}
```

Plan for `id`, `type`, `created_at`, `organization_id`, `organization_uuid`, `actor`, `control`, `action` and `status`, with `actor` as a nested object. These are not the only fields and values that Security posture activities can have, so let your handler pass through values it doesn't recognize.